**Windows user on Bedrock. I believe Claude Code's PowerShell tool is on by default for me. Correct, and can I turn it off?**

Correct. Claude Code 2.1.143 enabled the PowerShell tool by default on Windows for Bedrock, Vertex and Foundry users. To opt out, set this environment variable:

```
CLAUDE_CODE_USE_POWERSHELL_TOOL=0
```

The same release made the tool pass `-ExecutionPolicy Bypass`. That behavior has its own separate opt-out:

```
CLAUDE_CODE_POWERSHELL_RESPECT_EXECUTION_POLICY=1
```

The first variable opts out of the tool being enabled, while the second opts out of the execution policy bypass.